Excessive DOM updates are a risk when a browser chat interface draws a Claude API reply as it streams in. The stream emits an incremental content update for every token or chunk, and touching the page that often can be more rendering than the interface needs. The suggested remedy is to consider buffering: collect a few tokens, render them in one step, and then start collecting the next small group.